Amara manages tooling for a data science group whose Slack channels share a Claude Tag bundle, a common set of repositories for several places. She wants Claude to consult two GitHub repositories without altering them. One is new to the bundle and the other has been in it for months. As an Owner or Claude Tag admin, she can set both to **Read-only**, with different steps for each.

She opens the bundle from the **Bundles** tab under **Claude's access** in **Organization settings > Claude Tag**. For the new repository, she clicks **Add** under **What's in it**, chooses **Repository**, selects it, picks **Read-only** in the menu beside it, and clicks **Add**. For the one already held, she opens the **⋮** menu on its row and selects **Read-only**.

Another grant giving write access in a channel would keep the repository writable there.